**Pull request: make the retention job wait for active dreams**

*Problem.* Our retention job deletes old sessions and archives old memory stores. Some of them are inputs to dreams, the asynchronous memory-reorganizing jobs of Claude Managed Agents (research preview on the Claude API). The platform's 400 guard on a `pending` or `running` dream applies only to archiving the dream. It does not protect the dream's stores. Archiving or deleting the input store mid-run fails the dream with `input_memory_store_unavailable`, and deleting an input session fails it with `input_session_unavailable`.

*Change.* Before touching anything, the job finds active dreams and waits for each to end (Python SDK):

```python
import time

def wait_for_active_dreams(client):
    for dream in client.beta.dreams.list(limit=100):
        while dream.status in ("pending", "running"):
            time.sleep(10)
            dream = client.beta.dreams.retrieve(dream.id)
```

*Notes for reviewers*

- `list` returns the workspace's dreams newest first. Its `limit` defaults to 20, and 100 is the maximum; the `page` cursor paginates beyond one page.
- `include_archived` is left unset. Archived dreams are omitted unless it is `true`, and that suits us: only `completed`, `failed` or `canceled` dreams can be archived, so none of them is active.
- The inner loop is the standard polling pattern. Each `retrieve` call fetches the dream's current state, including `status` and `usage.input_tokens`.

*Alternative rejected.* We considered clearing active dreams out of the way instead of waiting. Archive is the wrong tool, since it answers 400 for a `pending` or `running` dream. Cancel does act on those two states, but it discards work we want, and it returns 400 if the dream reached `completed` or `failed` after we listed it.

*Known gap.* A dream created after this check is not covered.